**Briefing for code reviewers: calls to `attachVideo()` in Zoom web apps**

Anthropic's knowledge-work-plugins GitHub repository contains a partner-built Zoom plugin for Claude, and the plugin's video-sdk skill includes a video-rendering guide for the Zoom Video SDK for Web. Three of its points apply wherever code puts video on screen through `stream`, the SDK's media stream object.

**The method name.** Flag any use of `renderVideo()`. It is deprecated, and the first of the guide's key points is to use `attachVideo()` in its place.

**Quality changes.** Where code moves a participant to a different `VideoQuality` level, look for a `detachVideo()` call ahead of the new `attachVideo()` call. The guide's order is detach, then re-attach.

**Failure handling.** The guide wraps the call in try/catch inside a function named `safeAttachVideo`:

```javascript
async function safeAttachVideo(userId, quality) {
  try {
    const element = await stream.attachVideo(userId, quality);
    return element;
  } catch (error) {
    console.error('attachVideo failed:', error);

    if (error.type === 'INVALID_OPERATION') {
      console.log('User video not available');
    } else if (error.type === 'INTERNAL_ERROR') {
      await new Promise(r => setTimeout(r, 1000));
      return stream.attachVideo(userId, quality);
    }

    return null;
  }
}
```

The two branches treat errors differently. With `INVALID_OPERATION`, the user may have stopped video or may be absent from the session, so nothing is retried and the function returns null. `INTERNAL_ERROR` marks an internal SDK error, and the function waits 1000 ms before trying `attachVideo()` one more time. Other error types also reach the `return null` line.